**Hidden from context, present in the request**

A rarely used tool can stay invisible to Claude 4.5 and later models at the start of a Claude API request and appear only after the tool search tool finds it. Removing it from the `tools` array would be a mistake, because the API needs the full definition server-side to run the search and expand the results. The developer sends the name, description and input schema as usual, on every request, and adds one field to the definition: `defer_loading: true`.